**`user_profile_billing_not_authorized` and its `401` counterpart**

`user_profile_billing_not_authorized` refuses Claude API requests billed to a customer whose Linked billing connection (beta) has ended. Refusals typically begin within about 10 seconds, as long as the app still exists and no new connection has replaced the ended one. A request that carries the ended connection's access token can receive `401 authentication_error` instead, so error handling should cover both. On the developer's User profiles page the customer's profile reads **Unlinked**, and that same profile can be used to link the customer again.